Someone who needs to talk face to face with a person who speaks another language can put one phone between them and let Claude translate. Each translation is shown as text on that phone and read out loud. The name for this capability is live translation, a beta offered to Pro, Max, and Ultra subscribers in Claude for Android and in Claude for iOS on iPhone only. It comes with a warning: translation errors are possible, and the feature is not something to depend on for emergency, legal, or medical situations.